**After a hiccup, one of my Claude Managed Agents sessions switched to a status I haven't handled in code: `rescheduling`. What triggered it, and who acts next?**

A retryable error triggered it. In Claude Managed Agents, `rescheduling` means that the session is being (re)scheduled after such an error and is ready to be picked up by the orchestration system, so the next move belongs to that system. In the lifecycle, `rescheduling` leads to `running`, the status in which the agent actively works. Don't handle it like `terminated`, which is the irreversible end state and the one reached after an unrecoverable error. The status itself doesn't carry the error: errors surface as `session.error` events in the session's event stream.